**Allowed egress hosts** is a field on the **Capabilities** page of the Enterprise Admin Console. When it is filled in and a developer is signed in to the organization from Claude Code, Claude's shell commands run in a sandbox on macOS, Linux, and WSL2. A command that needs a host outside the list, such as a package install, fails. Two kinds of list have no effect in the terminal: one that has a `*` entry, and one whose only entries are **Package managers** and **Public web pages (web fetch)**.